**Is there a special request type for delivering async tool results on a message thread, or do I use the normal one?**

Use the normal continue request, the kind that follows a thread's initial create request in the Claude Messages API. Running results and late results go on it like any other new message. Late results come with a placement rule: put one in the request's first message, and within that message put it ahead of any text. Suppose a user asks a follow-up just as a report job finishes. The first message leads with the job's `tool_result`, and the follow-up text comes after. A late result placed elsewhere in `messages` can cause a 404 error or the `unexpected tool_use_id` error.